When an attorney directs Claude's work, checks what it produces against primary sources and records how AI was used, two purposes are served at once, in Anthropic's account. The attorney is exercising the ordinary duties of competence and supervision that cover every tool in a practice. The work also stays clear of unauthorized-practice concerns, because Claude is operating under a lawyer instead of replacing one. Anthropic states this as its own view as of June 2026, not as legal advice.